An appliance-repair app lets technicians photograph a broken dishwasher and ask what to check. Its developer has been chopping service manuals into small pieces and having technicians type out what the photo shows, on the assumption that the model can take only short text.

Claude Opus 5 (`claude-opus-5`), a legacy model that is still available, removes the need for both habits. It accepts text and images as input, so the photo can go in alongside the manual. Its context window is 1M tokens, so any manual that fits within that size can be sent whole.

Two limits shape the reply. Claude Opus 5 produces text only, so it can describe a repair in words but will not return a picture. On the synchronous Messages API, its maximum output is 128K tokens.